After a month of testing, a game studio has a long list of finished sessions from its level-design agent on Claude Managed Agents. Some are worth rereading, and others are throwaway experiments. A developer assumes he can shelve them all and reopen any of them for more work later.

Managed Agents offers two operations, and neither can be undone. Archiving makes a session read-only and is not reversible. Deleting permanently removes the session, its event history, its container and its checkpoints.

He should archive the sessions that the team wants to read but will never continue, delete the throwaway ones, and leave alone any that may need more work. With the `ant` CLI, where `$SID` holds the session ID:

```sh
ant beta:sessions archive --session-id "$SID"   # read-only from now on
ant beta:sessions delete  --session-id "$SID"   # permanently removed
```